A travel video creator already brainstorms her scripts by chatting with Claude. Once a concept takes shape, she has to leave the chat to make the pictures, the footage, and the narration, and she loses her train of thought each time she switches.

Higgsfield MCP is the connection that keeps this work in one chat. Higgsfield AI is an AI creative production platform offered through the Claude Marketplace, and its listing describes a way to create directly from Claude: connect Higgsfield MCP to Claude, then develop ideas and generate images, videos, and voiceovers in the same conversation. With the connection in place, the creator can work out a concept for a coastal road trip episode and then generate an image, a video, and a voiceover without moving to a different conversation.